**If diagnosed breakdowns and exported stoppages end up in one log, how can I tell where a row came from? I'm new to the claude-for-manufacturing plugin.**

Check `source_system`, a required string on every downtime record. A record that comes from a diagnosis carries `breakdown_diagnosis`. Export rows carry `mes_export` or `historian_export`, corresponding to the MES (manufacturing execution system) export and the historian export. Note the spelling: the field value uses an underscore, while the skill that emits the record is named `breakdown-diagnosis` with a hyphen.

```yaml
source_system: breakdown_diagnosis
```

The stoppage fields of a diagnosed record are identical in shape to an export row, and `daily-production-report` treats the record as a row in the downtime log that it already reads.